# Questions and Answers: Speed Claims in Powered by Claude Listings

Several businesses in Powered by Claude, Anthropic's curated directory on claude.com of companies that use Claude, mention speed in their entries. The questions below cover three of them and keep each claim with the listing that makes it.

**Which listing promises to turn hours into minutes?**
Uptycs's entry makes that claim. Uptycs delivers a Claude-powered AI security assistant, and its listing says the assistant helps security teams detect threats faster, investigate deeper, and respond confidently, "transforming hours of manual analysis into minutes."

**What does Triple Whale say it makes faster?**
Decisions are the subject of Triple Whale's claim. The directory, which files the company under Business intelligence, describes it as the agent-powered intelligence platform for decisions that are faster and more confident across a business.

**Does Trail of Bits make a claim about speed?**
Trail of Bits links Claude to quick experimentation. The company, which uses Claude in security and vulnerability research, states that Claude is ideal for two activities: rapid prototyping and exploring security-related ideas. Its entry names no specific Claude model version for this view.

**How do the three claims differ?**
Each attaches speed to a different activity. For Uptycs it is the analysis done by security teams, for Triple Whale it is business decision-making, and for Trail of Bits it is prototyping. Uptycs alone among the three frames its claim as a before-and-after comparison of time. Confidence appears in two of the entries, since Uptycs speaks of responding confidently and Triple Whale of more confident decisions.